**Q: I've heard that Anthropic's position on safety was part of what attracted Thomson Reuters. True?**

Yes, that matches what the company's CTO said. Joel Hron of Thomson Reuters is quoted in Anthropic's customer case study as saying, "What drew me to Anthropic early on was their stance on safety and ethics—that really aligned with our core ideologies." Anthropic's focus on safety is listed in that case study as the first of three key factors behind Thomson Reuters' choice to deploy Claude in Amazon Bedrock.